Each session feature in the Zoom Video SDK for Web has its own access method. Live captions come from `getLiveTranscriptionClient()`, breakout rooms from `getSubsessionClient()` and RTMP streaming from `getLiveStreamClient()`. Cloud recording is reached through `getRecordingClient()`, messages through `getChatClient()`, and custom commands such as reactions through `getCommandClient()`. A collaborative whiteboard uses `getWhiteboardClient()`, while video, audio, screen share and devices sit behind `getMediaStream()`. The Zoom plugin's video-sdk/web skill calls these objects feature clients, and all of them are obtained from the VideoClient.

```javascript
const chatClient = client.getChatClient();
const recordingClient = client.getRecordingClient();
```